**Q: My Claude Code cloud session kicked off a long test run in the background, and the session had stopped by the time I came back. Will the tests pick up where they were if I reopen it?**

No. A cloud session runs in a cloud VM rather than on your machine, and it stops after a period of inactivity. When that happens, the VM is reclaimed. Reopening the session brings back your conversation history, so you can read what you and Claude discussed. Background work that was still running when the session stopped is gone, and that includes your unfinished test run. If you still need the results, ask Claude to run the tests again.